**I clicked Subscribe on a resource in the MCP Inspector and there's no status indicator. Did it work?**

If your server's Protocol Era is `legacy` (the Inspector's default, meaning MCP before the 2026-07-28 revision), that is the expected look. Clicking **Subscribe** sends `resources/subscribe`, and the Subscriptions section simply lists the resource URI. A legacy subscription is a session flag and not a long-lived stream, so there is no stream-status badge to show.

You see it working when the resource changes. The server emits `notifications/resources/updated`, and the Inspector stamps the last-updated time on the subscribed tile. Trigger a change on the server and watch that timestamp.